A circuit board design tool lets Claude start autorouting jobs that run for minutes. The product manager wants a sidebar listing the jobs in progress, and the developer searches the API responses for such a list.

The Claude Messages API doesn't provide one. With async tools, the application answers a slow call with a `tool_result` marked `status: "running"` and sends the outcome later. The API doesn't report which of those calls are running, and it reads a call's state only from the conversation in `messages`. A call stays running until its final result, any `tool_result` block without `status: "running"`, appears there.

The bookkeeping therefore belongs to the application. It runs the autorouter, keeps track of the running calls (for example, by `tool_use_id`), does the waiting, and sends each result when it's ready. The sidebar can draw on that same record.